**Q: Our plugin audit table still shows a plugin that no longer exists. We never saw any deletion event. Did we miss one?**

There may have been none to see. In the Claude Enterprise Plugins API, a plugin removed by a Git synchronization or an account deletion disappears without an event, and only the full list reveals that it's gone.

Have your nightly security job fetch everything, every time:

```
GET /v1/organizations/plugins?limit=100
```

Keep paging until `next_page` is `null`. From each listed plugin, read `reach` (how far the served version reaches on members' machines and beyond) and `content_scan` (its scan result). Don't narrow the run to recently changed plugins, because `updated_at` can also miss changes.